Five analysts in financial planning and analysis (FP&A) at a manufacturer each write monthly commentary their own way, and the finance manager spends hours making the pieces match. She already has a Claude skill, a written procedure for one task, that produces the format she wants.

Sharing that skill solves the mismatch. It packages her process, so colleagues can run it on their own cost centers and get commentary in the same format. Skill sharing is available on Team and Enterprise plans, unless sharing is off for the organization. Once she shares it, the analysts can turn the skill on and run it, but they can't change it. An analyst who wants the shared skill to work differently has no way to edit it directly.